**Q: Alts platform returns no capital call data. Does the meeting prep estimate a schedule?**

It must not. When the read of an alternative investment platform marks capital calls as not available, the `/pre-meeting` skill in Claude for Financial Advisors has the held-away alts line say that the platform doesn't give them. If the read quoted any of the platform's own wording, the line uses those words. Two shortcuts are ruled out. Claude is told never to work out a schedule of calls from an unfunded commitment, and never to write "none" when the platform didn't say so. A platform that doesn't supply call data has not stated that no calls are coming.